The government / legal aid / clinic branch of the `cold-start-interview` skill belongs to the product-legal plugin in Anthropic's anthropics/claude-for-legal repository. For users in these settings, the skill tells Claude to keep the escalation structure but relabel its roles, substituting the supervision chain used in that setting: supervising attorney, director, oversight committee. Claude is also told to ask whether any restrictions apply to the user's practice.